**Filtering without an expression language**

Ravi is writing a Model Context Protocol (MCP) server for an incident tracker. His users want to be told only about P1 incidents for one service, and he starts looking for the standard filter-expression syntax that clients should send.

The MCP Events Extension (SEP-3415, created 2026-10-05, status Final) has no such syntax. Subscription arguments are simple key-value pairs, with no CEL, JSONPath or complex predicate language; a rich query language is out of scope for this revision.

Each server defines its own argument semantics through `inputSchema`, the schema that every event type returned by `events/list` carries for its subscription arguments. Ravi can declare one argument for priority and another for service, and his server decides what they mean. A client then subscribes with `(name, arguments)`, supplying plain values for those keys.